**Token-threshold compaction in the Ruby tool runner on API version 2026-10-21**

To have a Ruby tool runner conversation summarized automatically at a token threshold, ask the Claude API to do it. Add the `compact-2026-01-12` beta and a `:compact_20260112` edit to the parameters you already pass:

```ruby
client.beta.messages.tool_runner(
  # ...
  betas: ["compact-2026-01-12"],
  context_management: {edits: [{type: :compact_20260112, trigger: {type: :input_tokens, value: 100_000}}]}
)
```

This is server-side compaction. It takes over from an older client-side setting that began raising `ArgumentError` in Ruby SDK v1.74.0 and no longer exists in the SDK for `2026-10-21`. That removed keyword was `compaction_control:`.